A worker script that Tobias wrote asks his agent environment for a job, and now and then it crashes on a `NoneType` error. He also wants an overview of the queue for his dashboard.

Both needs belong to the beta resource `client.beta.environments.work` in the Anthropic Python SDK, which handles an environment's work queue. The `poll` method calls GET `/v1/environments/{environment_id}/work/poll`, and its return type is `Optional[BetaSelfHostedWork]`. A `None` result is therefore possible, and the script has to test for it before using the value.

```python
work = client.beta.environments.work.poll(environment_id, **params)
if work is not None:
    print(work)

stats = client.beta.environments.work.stats(environment_id)
```

In this code, `client` is the SDK client and `params` holds the request parameters. For the dashboard, `stats` takes only the environment ID, calls GET `/v1/environments/{environment_id}/work/stats`, and returns a `BetaSelfHostedWorkQueueStats` object.